**A stitch chart image and a two-line note**

The agent behind a knitting-pattern app needs a PNG chart of stitch symbols and a very short note on yarn weights. The developer began converting the image into text so that it could be pasted into the Terraform configuration.

No conversion is required. In the Anthropic Terraform provider, `anthropic_skill` publishes a folder of files as a skill, one `file` block per file. Next to `path`, a block sets exactly one of two arguments. `source` takes the path of a file on disk, and binary files work. `content` takes text written in the configuration.

```hcl
file {
  path   = "knitting/stitch-chart.png"
  source = "assets/stitch-chart.png"
}

file {
  path    = "knitting/yarn.md"
  content = "Default to worsted weight."
}
```

Don't set both arguments in one block. The skill also needs a block for `knitting/SKILL.md`.